**Q: Which effort level should I pick for everyday coding with Opus 4.7, and why not just go to the top one?**

Anthropic recommends `xhigh` for most coding and agentic work with Claude Opus 4.7. Effort levels govern the tradeoff between reasoning and latency, and `xhigh` sits between `high` and `max`. In its April 16, 2026 guidance for Claude Code, Anthropic recommends it especially for intelligence-sensitive tasks such as designing APIs and schemas, migrating legacy code and reviewing large codebases. As for skipping `max`, Anthropic's reason is token use: it says `xhigh` offers strong autonomy and intelligence without the runaway token usage that `max` can produce on long agentic runs.